**`BetaLocalFilePolicy` (Python SDK)**

`BetaLocalFilePolicy`, imported from `anthropic.tools.browser`, confines uploads and downloads for the beta browser toolset in Anthropic's Python SDK. It takes `upload_roots`, `download_dir` and `expose_download_paths`. Below, `MyBrowser` is your driver class and must implement `file_upload`, `url_policy` is your check on `navigate` URLs, and `make_confirm()` is your function returning the approval callable. That `confirm` callable is required for `file_upload`.

```python
from anthropic.tools.browser import BetaLocalFilePolicy

browser = MyBrowser(
    backend,
    configs={"file_upload": {"enabled": True}},
    confirm=make_confirm(),
    url_policy=url_policy,
    file_policy=BetaLocalFilePolicy(
        upload_roots=["/task/uploads"],
        download_dir="/task/downloads",
        expose_download_paths=False,
    ),
)
```